`syncClaudeAiPlugins` concerns the plugins an engineer has enabled for their claude.ai account. When Claude Code managed settings give it the value `false`, Claude Code neither downloads nor loads those plugins.

```json
"syncClaudeAiPlugins": false
```

It is one of four managed keys that control where skills, agents, and plugins come from, alongside `strictKnownMarketplaces`, `disableSideloadFlags`, and `strictPluginOnlyCustomization`.